**Q: My MCP client has a one-click install button for local servers. Can it just run something without telling me what it is?**

It isn't allowed to. Under SEP-1024, Model Context Protocol (MCP) clients that offer one-click installation of local servers are required to show you the exact command before it runs.

Seeing the command does not make the server safe, because the consent dialog only helps if you know what to look for. Once you approve, the command starts an ordinary process with your user account's access. A typosquatted package name, one that closely imitates a real package, is an example of something you could approve without noticing. Read the command and be sure you know where the server comes from before you accept.